Because `agent_id` goes unchecked when Keycloak accepts grants from self-hosted Claude Managed Agents, agents are told apart by giving every one, subagents included, a separate user. Such a user joins no group and holds just the roles matching its agent's scopes, apart from the `default-roles-` role that Keycloak adds, which need not be removed. The roles are assigned on the user's **Role mapping** tab.